**Why does Anthropic's orchestration mode example have two subagent limits?**

*`MAX_CONCURRENT` and `MAX_TOTAL_SUBTASKS` look redundant to me. Couldn't one number do?*

They bound different things. In this Claude API example, the model calls a Workflow tool to hand subtasks to parallel subagents, and a normal run uses these values:

- `MAX_CONCURRENT` is 10, the most subagents allowed to be running at one moment.
- `MAX_TOTAL_SUBTASKS` is 200, the most subtasks the model may queue in one Workflow call.

Keeping them apart means the model can lay out a big backlog while only a limited number of subagents execute simultaneously, so a long plan does not launch in one burst. One language differs: the PHP port runs sequentially and pays no attention to `MAX_CONCURRENT`.